Would a second opinion on tough decisions force a farm planning assistant to give up its direct helpers or its bulk background jobs? Its developer assumes the three are alternative modes.

They aren't. In Claude Managed Agents (beta, header `managed-agents-2026-04-01`), `workflows` (programs the agent writes to run many agents in the background), `subagents` (direct delegation) and `advisor` (a model consulted for guidance) sit side by side in one `multiagent` block, each enabled or disabled on its own. The planner can, for instance, keep workflows, drop delegation and add an advisor:

```json
{
  "multiagent": {
    "type": "multiagent_20261001",
    "workflows": { "type": "enabled" },
    "subagents": { "type": "disabled" },
    "advisor": { "type": "enabled", "model": "claude-opus-5-6" }
  }
}
```

Unlike the other two, `advisor` takes no list of agents, and an enabled advisor must have `model`. Neither the `multiagent_20261001` type nor advisor models are available on Amazon Bedrock.